**Troubleshooting: file locations and edits in a Claude Managed Agents sandbox**

These entries cover the Claude Managed Agents beta on the Claude API, where files uploaded through the Files API are mounted into a session's sandbox through the `resources` array.

**Nothing exists at `/data.csv`, although that was the `mount_path`.**
The value of `mount_path` is not the final sandbox location. It is rooted under the uploads directory of the session, so the file sits at `/mnt/session/uploads/data.csv`. Point the agent at that full path.

**The file isn't under its expected name in the uploads directory.**
Check whether the resource entry included a `mount_path`. Without one, the placement is `/mnt/session/uploads/<file_id>`, which is built from the file's ID. Supply a `mount_path` when you want to choose the name yourself.

**The agent couldn't change a mounted file.**
This is expected. A mounted file is a read-only copy: reading is allowed, and modifying the original upload is not. The way to get an edited version is for the agent to save it at a new path inside the sandbox and continue from there.

**The edited result needs to come back to the application.**
Have the agent write it to `/mnt/session/outputs/`. Files saved in that directory become available through the Files API, scoped to the session. In the Python SDK, list them by passing the session ID as `scope_id`, a filter that requires the beta header:

```python
files = client.beta.files.list(
    scope_id="sesn_abc123",
    betas=["managed-agents-2026-04-01"],
)
for file in files:
    print(file.id, file.filename)
```

**An output file is missing from that list.**
Outputs show up shortly after the agent finishes writing them, sometimes a few seconds after the session goes idle. List again after a short delay.